A colleague left Noor an ID in a config file and a note asking her to check that item in their Claude organization and adjust it from the team's Go admin tool. Creating a second one would leave a duplicate.

The ID identifies a ClaudeTag bundle, and the Anthropic Go SDK's beta `ClaudeTag.Bundles` service reads and changes an existing bundle through `Get` and `Update`. Both take the bundle ID as a string after the context:

```go
bundles := client.Beta.Organization.ClaudeTag.Bundles
bundle, err := bundles.Get(ctx, bundleID, anthropic.BetaOrganizationClaudeTagBundleGetParams{})

var params anthropic.BetaOrganizationClaudeTagBundleUpdateParams
// fill params before calling
bundle, err = bundles.Update(ctx, bundleID, params)
```

`Get` performs GET /v1/organizations/claude_tag/bundles/{bundle_id}, while `Update` performs POST on the identical path. Either way, the result is a `*anthropic.BetaClaudeTagBundle`, so Noor can reuse the same variable for both calls.